# Timeline: how the tool runner's client-side compaction option was retired

The tool runner in Anthropic's TypeScript and Ruby SDKs once had an option that compacted (summarized) a conversation when it passed a token threshold. The option went through three stages.

**Stage one: working.** TypeScript code passed `compactionControl: { enabled: true, contextTokenThreshold: 100_000 }` to `client.beta.messages.toolRunner`. Ruby code passed `compaction_control: {enabled: true, context_token_threshold: 100_000}` to `client.beta.messages.tool_runner`. The summary came from an extra request made by the client.

**Stage two: failing when passed.** TypeScript SDK v0.129.0 threw an `AnthropicError` when it received `compactionControl`. Ruby SDK v1.74.0 raised an `ArgumentError` when it received `compaction_control:`.

**Stage three: removed.** The SDK versions for Claude API version `2026-10-21` delete both options. In TypeScript, the tool runner's parameters type doesn't include `compactionControl`, so the compiler reports an unknown property. The module `@anthropic-ai/sdk/lib/tools/CompactionControl` is also gone, so imports from it must be deleted.

**What takes its place.** Server-side compaction summarizes the conversation inside the Claude API, which spares the client the additional request. A Ruby runner that kept the same 100,000-token threshold would look like this:

```ruby
runner = client.beta.messages.tool_runner(
  # ...
  betas: ["compact-2026-01-12"],
  context_management: {
    edits: [{type: :compact_20260112, trigger: {type: :input_tokens, value: 100_000}}]
  }
)
```

The feature is a beta, hence the `betas` entry. The number from the old `context_token_threshold` moves into the trigger's `value`, provided that it is at least 50,000 tokens, the minimum for server-side compaction.